Once a new IP register is written, the user of the IP Counsel plugin (`ip-legal`) is shown what it contains and what remains open. Assets are counted by type, with trademarks split into registered and pending and patents into granted and pending. Further counts cover deadlines computed, agent-managed or jurisdiction-TBC assets to confirm with foreign associates, and unknown assets whose key dates should be filled in before relying on reports. A last line points to `/ip-legal:portfolio --report`. This summary closes the initialise mode of the `/ip-legal:portfolio` skill in Anthropic's claude-for-legal repository.